**Q: I'm building a timeline from the Compliance API. Which event marks the moment a teammate-submitted agent proxy credential actually starts being used?**

Look for `ccr_agent_proxy_provisioning_link_enabled` in `GET /v1/compliance/activities`. A credential submitted through an agent proxy provisioning link (a one-time link from an organization owner) starts out paired with a disabled rule. This activity records that an organization owner enabled the credential: the disabled rule created at submission was switched to enforce, so the credential now takes traffic.

The `rule_id` field names the rule that was switched, for example `"apr_01HX..."`. The activity also carries `credential_id`, `link_id` and `profile_id`, the agent proxy profile the credential lives in.

```
GET /v1/compliance/activities?activity_types[]=ccr_agent_proxy_provisioning_link_enabled
```